Fallback credit, the Messages API feature that discounts a retry on another Claude model after a refusal, is in beta (`fallback-credit-2026-07-01`) wherever it is supported. The platforms are the Claude API, Claude Platform on AWS, Amazon Bedrock, Amazon Bedrock (bedrock-runtime), Microsoft Foundry, and Claude Models on Google Cloud in both its Anthropic managed and Google managed forms. On Amazon Bedrock and on Claude Models on Google Cloud (Google managed), there are no workspaces, and the token is bound to your caller identity.